**How much control does the program need? Options for Go tool use**

Anthropic's Go SDK offers several ways to drive a Claude conversation with tools. All but the last use the beta tool runner, the SDK's automatic tool loop.

**Only the final answer matters.** Call `RunToCompletion()`. A command that asks one question and prints the reply needs nothing more.

**Every message matters.** Range over `All()`, an iterator over the messages of the conversation. It serves for inspecting or validating what passes through.

**The program sets the pace.** Call `NextMessage()` to move forward one step and read the message before continuing.

**Output should stream.** This choice is made at construction. Build the runner with `NewToolRunnerStreaming()` and consume it through `AllStreaming()`.

**An existing runner app needs an approval step.** Place the gate in the handler of the tool in question. The application stays on the runner.

**The program runs the loop itself.** A manual loop suits human approval, custom logging and conditional execution. The code defines tools with `ToolParam`, checks `StopReason` on each response, executes the tools, and sends `tool_result` blocks back. The definition step looks like this:

```go
addTool := anthropic.ToolParam{
    Name:        "add",
    Description: anthropic.String("Add two integers"),
    InputSchema: anthropic.ToolInputSchemaParam{
        Properties: map[string]any{
            "a": map[string]any{"type": "integer"},
            "b": map[string]any{"type": "integer"},
        },
    },
}
tools := []anthropic.ToolUnionParam{{OfTool: &addTool}}
```

The input schema here is a map, and each `ToolParam` is wrapped in a `ToolUnionParam` for the `Tools` slice.